A break reminder is an optional Claude setting that delivers a gentle nudge once the user has spent a set amount of time with Claude in a day. The user picks that amount. The reminder is not a hard lock, which means the user can carry on after seeing it. Break reminders are in beta on the Free, Pro, Max, and Ultra plans.